The mismatch-classes reference of `data-consolidate`, a skill in Anthropic's Claude for Manufacturing plugin, states the rule "A count on its own is not a finding." A mismatch here is a row that finds no partner when two datasets are joined on a key. The reference contrasts two reports. "312 mismatches" tells a plant person nothing they can act on, while "298 of them are one export covering three days the other does not" tells them to re-run tomorrow.